The founder of a language tutoring app is budgeting for refused requests that her app resends to another Claude model. Her spreadsheet has a line for re-caching each lesson history and an empty line for whatever fee a discount might carry.

The fee line can stay at zero. Fallback credit, a Claude Platform beta enabled with the header `fallback-credit-2026-07-01`, has no charge of its own. It changes one part of the retry's bill. The tokens that the refused request read from its cache are billed at the cache read price of the fallback model, meaning the model that serves the retry, instead of at that model's cache write price. Everything else on the retry is billed at the usual model prices. Since the price of a cache read differs by model, she should fill in the rate for the specific fallback model that her app uses.